**Giving saved conversations names and labels**

Mei runs a small translation agency, and her developer built a drafting tool on the Claude Agent SDK for TypeScript. She wants to retitle a saved conversation after the client it concerns and mark it as finished. For now she tracks both in a spreadsheet.

The SDK has a function for each. Version 0.2.74 added one for renaming session files, and version 0.2.75 added one for tagging them:

```ts
renameSession(sessionId, title, opts?)
tagSession(sessionId, tag, opts?)
```

Version 0.2.75 also added `tag` and `createdAt` fields to the `SDKSessionInfo` type, so the tool can show each session's label and creation time.

For error handling, version 0.3.352 added `code: 'SESSION_NOT_FOUND'` to the errors that `renameSession()` and `tagSession()` throw for a session that was not found.